A service account that you import into Terraform is guarded against being destroyed or replaced even if its block says nothing about protection. The same goes for one that an earlier build of the Anthropic Terraform provider created. The reason is the `deletion_protection` argument, which is `true` by default on the resources that have it. Besides `anthropic_service_account`, examples are `anthropic_skill`, `anthropic_federation_rule`, and `anthropic_workspace`. Such a resource stays protected until the argument is turned off.